Session creation fixes a roster agent's own domain filters for a multiagent Claude Managed Agents session, whereas the coordinator's filters can still change. After such a change, each thread obeys the coordinator's new lists from its next turn, together with its roster agent's original ones. Removing a host from the coordinator's `allowed_domains` thus cuts it off for all threads' `web_search` or `web_fetch` calls. The mechanism is a tools update sent while the session is idle.